**Q: I just cloned anthropics/claude-code-action and want to run the tests. It's a Node project with jest, right?**

No. The runtime for the claude-code-action repository is Bun, not Node, and tests run with `bun test` rather than `jest`. The repository's CLAUDE.md lists these development commands:

```bash
bun test                # Run tests
bun run typecheck       # TypeScript type checking
bun run format          # Format with prettier
bun run format:check    # Check formatting
```

Keep in mind what those tests cover. Everything in this repository is a unit test. Integration testing takes place in a separate repository called `install-test`, so `bun test` here does not run the integration tests.